`claude-opus-5-6` is the model ID for Claude Opus 5.6. Before you put it in Messages API requests, confirm that your platform offers the model. Then change the ID and update any SDK, framework, or gateway that needs to recognize it. These steps apply to every starting model, including Claude Opus 5.5, earlier Opus models, and Claude Sonnet 5 or later.